`data_refreshed_at` is the freshness marker in Claude Platform's Usage and Cost Analytics API (beta). Every response includes it, and it gives the point where complete data ends. It trails the present because data typically lands within 4 hours and may need as long as 24. The field doubles as a guide for repeatable queries: set `ending_at` at or before a value already seen, and the results are stable. Closed months can still be revised, so billed amounts come from the invoice.